A new message in the email-agent demo from the anthropics/claude-agent-sdk-demos repository sets off a fixed sequence. First an `email_received` event fires. The listeners that match are looked up, and each TypeScript listener is called in the form `handler(email, context)`. Its result comes back, and the run is written to a log. The part of this Claude Agent SDK demo that receives the event, does the matching, makes the calls and logs them is the ListenersManager.